Leila produces a panel podcast recorded over Zoom, and her engineer is writing a Linux program to capture the sound. She wants one combined track for a quick listen and a separate track for each guest so she can edit voices individually.

Both come from callbacks on `IZoomVideoSDKDelegate` in the Zoom Video SDK on Linux, as the Zoom plugin's guide in Anthropic's knowledge-work-plugins repository shows. `onMixedAudioRawDataReceived` delivers the mixed audio, and `onOneWayAudioRawDataReceived` delivers per-user audio along with the `IZoomVideoSDKUser*` it belongs to. Each passes an `AudioRawData*`, whose buffer holds raw 16-bit PCM samples:

```cpp
// In IZoomVideoSDKDelegate
void onMixedAudioRawDataReceived(AudioRawData* data) override {
    char* buffer = data->GetBuffer();           // PCM 16-bit
    unsigned int len = data->GetBufferLen();    // Bytes
    unsigned int sampleRate = data->GetSampleRate();  // Hz
    unsigned int channels = data->GetChannelNum();    // 1=mono, 2=stereo
    
    // Play or save audio
    PlayAudio(buffer, len, sampleRate, channels);
}

void onOneWayAudioRawDataReceived(AudioRawData* data, IZoomVideoSDKUser* user) override {
    // Per-user audio
}
```

The engineer uses the first callback for the combined track and the second for the guest tracks.